Last quarter, an engineer at a brewery-inventory assistant linked the company's AWS account in Anthropic's Verification Portal. He now takes that link to mean the account is partway to serving breweries without retention on Amazon Bedrock.

On Amazon Bedrock, zero data retention (ZDR) applies to a whole AWS account and is set up per account. The starting point depends on whether AWS already turned ZDR on, which the Anthropic account team can confirm.

If the account doesn't have ZDR, setup begins at **Request access in AWS**, even though the account is already linked.

If it does have ZDR, no opt-in is needed. The engineer checks which breweries are eligible end customers and moves all other traffic to an account without ZDR. After that, he continues with **Check the models and set the retention mode**.